**One product, two Claude features. One classification or two?**

Two. On Claude Platform, each offering inside a product gets its own promptable or non-promptable classification. Promptable means your customers can give Claude open-ended instructions and get open-ended output, while non-promptable means the offering reliably limits at least one of those.

Take a product with a fixed recap and an open chat. The recap is non-promptable, since you write the instructions and people receive a summary. The chat is still promptable, and sitting beside the recap doesn't change that. Getting each one right matters when you offer customers Enterprise Frontier Safeguards (EFS) or, on certain models, zero data retention (ZDR).